# Porting Claude Fable 5.2 Across Clouds: What Changes at Each Stop

An application that already calls Claude Fable 5.2 on the Claude API uses the model ID `claude-fable-5-2`. Moving it to another platform raises three questions: what the model is called, which endpoints exist, and whose lifecycle schedule applies.

**Stop 1: Microsoft Foundry.** Requests carry a deployment name. By default that name equals the Claude API model ID (the alias, for models that have one), so `claude-fable-5-2` continues to apply when the default is kept. Foundry tracks the Claude API lifecycle schedule.

**Stop 2: Claude Models on Google Cloud.** Both offerings, Google managed and Anthropic managed, use the same `claude-fable-5-2` string. The Google managed offering provides global, multi-region and regional endpoints, and its lifecycle dates are its own.

**Stop 3: Claude Platform on AWS.** The ID is again unchanged.

**Stop 4: Amazon Bedrock.** Here the string changes. Bedrock IDs carry a prefix: Fable 5.2 is `global.anthropic.claude-fable-5-2`, and Claude Haiku 5.5, known as `claude-haiku-5-5` on the other platforms, is `anthropic.claude-haiku-5-5`. Two endpoint distinctions matter:

- *bedrock-mantle versus bedrock-runtime.* A Claude model's Bedrock ID is normally given for bedrock-mantle. When Bedrock serves a model on bedrock-runtime only, its inference profile ID is given in place of that.
- *Global versus regional.* Starting with Claude Sonnet 4.5, Bedrock offers global endpoints that route requests dynamically and regional endpoints where data routing is guaranteed.

The same pattern covers the other latest models, Claude Opus 5.6, Claude Sonnet 5.6 and Claude Haiku 5.5: one ID serves the Claude API, Foundry, both Google Cloud offerings and Claude Platform on AWS, and Amazon Bedrock needs a separate entry.